**Q: Can Pelanor customers set up their own cost alerts just by describing them?**

That is the purpose of Agent Composer, a feature of Pelanor's Claude-powered cloud cost platform. Anthropic's case study on Pelanor said Agent Composer would launch in August, without stating the year. It lets customers define custom monitoring goals in plain English and have Claude create the complete automation. The case study gives two example requests: "alert me if any customer's costs exceed 30% of revenue" and "watch for new service adoption across engineering teams." Pelanor presented the feature as part of its vision of cost management happening automatically through intelligent agents.